Leaders who need to move an enterprise AI program out of its pilot and into production are the audience for a guide that Anthropic wrote with Accenture. It covers seven considerations for that move and the decisions leadership has to make along the way. Anthropic introduced the guide on September 14, 2026, in a Perspectives article filed under Claude Enterprise and titled "Deploying AI from pilot to production."